**A conversation at the whiteboard: sizing `max_tokens` when Claude thinks**

**Priya:** Our Claude Opus 5.5 chats get long. Should `max_tokens` grow each turn to cover all the thinking so far?

**Tomás:** No. That limit is charged only for thinking, Claude's reasoning before the answer, that the current request generates. It's billed as output and it also sits in the context window. Thinking from previous requests or previous turns never counts toward `max_tokens`.

**Priya:** So old thinking is free?

**Tomás:** It's input. Opus 5.5 keeps earlier turns, so those blocks use the context window and are billed as input tokens. Earlier requests of the turn in progress work that way on any model. Only earlier-turn thinking on a stripping model, like Claude Haiku 4.5, takes no space and isn't billed.

**Priya:** Our blocks come back with an empty `thinking` text. Those must be tiny.

**Tomás:** A kept block counts at the length of the full thinking, empty text or not. One Opus 5.5 exchange shows it: the first request had 64 input tokens and 505 output tokens, 163 of them hidden thinking. The follow-up had 583 input tokens. The first exchange totals 569 with the hidden thinking and just 406 without it.

**Priya:** Then input plus `max_tokens` may exceed the window. Do we get rejected?

**Tomás:** The Claude API accepts that request. If generation actually reaches the limit, it stops and `stop_reason` is `model_context_window_exceeded`.

**Priya:** I'd like to know beforehand.

**Tomás:** Use token counting. It measures a conversation before you send it.